A mobile developer keeps several Claude Code sessions open and loses track of which is which. He also wants to change how much effort the model applies, and to run a script each time a long conversation has been compacted.

Three additions in Claude Code 2.1.76 match these needs. The `-n` / `--name <name>` CLI flag sets a display name for the session at startup:

```bash
claude --name checkout-bug
```

The `/effort` slash command sets the model effort level, and since 2.1.80 it also shows what auto currently resolves to. For the script, he uses the `PostCompact` hook, which fires after compaction completes.